**My bucket has said "Draining" for weeks. When does it finish?**

*I'm new to Enterprise Frontier Safeguards and assumed Draining was a countdown that clears once it's done.*

It isn't a countdown, and it won't end by itself. For a customer-owned Amazon S3 bucket used with Enterprise Frontier Safeguards (EFS, in beta), **Draining** means that no workspace uses the bucket now, but one did. The status ends in one of two ways: you delete the storage destination, or you select the bucket for a workspace again.

While it shows **Draining**, keep all of these in place:

- the bucket
- its versioning
- its lifecycle rules
- its KMS key
- its IAM roles